**My colleague started the bug-fix thread with Claude Tag, but I own that code and want it done differently. Do I need her to relay that, or should I tag @Claude and start over?**

Neither step is needed. Anyone in a Claude Tag thread can ask for a change or a different approach, whoever made the original request. Write your reply in the same thread, and you don't have to tag Claude again. Claude then updates the pull request it already opened. Say you own the export code and want the fix placed elsewhere in it: post that in the thread, and the revision shows up in the same pull request.